**Q: Do I need a separate compile step before I can try the Claude API from TypeScript? I only want to see one response today.**

The Claude API quickstart has no such step: it executes its `quickstart.ts` file with `npx tsx quickstart.ts`. Before that, it prepares the project directory with three npm commands, the last of which installs the Anthropic TypeScript SDK, `@anthropic-ai/sdk`:

```bash
mkdir claude-quickstart && cd claude-quickstart
npm init -y
npm pkg set type=module
npm install @anthropic-ai/sdk
```

Keep the middle command, `npm pkg set type=module`, when you copy these. Next, write your code in `quickstart.ts` and launch it:

```bash
npx tsx quickstart.ts
```

Have credentials ready first. Either sign in with `ant auth login` or set the `ANTHROPIC_API_KEY` environment variable, and the SDK picks them up automatically.